**Is there a worked example anywhere of using Claude to run our performance review cycle? I'm in HR, not engineering.**

Yes. Claude Academy has an HR use case called "Performance review administrator", built for Claude Cowork and listed as taking about 10 minutes. It shows an HR administrator how to turn the company's performance framework into a skill named /manager-review, which every manager then runs. A skill here is a reusable process that Claude follows when someone calls it by name. As the administrator, you author the skill once from your framework, rating definitions and review template, and then share it. Each manager gets the same steps for gathering input, scoring against your competencies and drafting the review.